A product manager drafting a scorecard for picking an AI model asks which criteria mattered to a company that connects many ad platforms. Anthropic's case study on Advolve, a digital marketing automation company, lists five Claude qualities on which Advolve's decision centered. The first was advanced code generation for complex technical implementations. The second was consistent reliability, with lower hallucination rates. Third came superior performance in technical validation tasks. Fourth was comprehensive documentation and implementation support, and fifth was sophisticated orchestration of workflows across multiple platforms. The case study sums up the choice as Claude's superior capabilities in orchestrating complex systems, reached after Advolve evaluated multiple AI models. These are the reasons as the case study reports them for Advolve.